A team building a language-tutoring app wants each request to Claude to carry two things: the identity of the current trace and the extra context values their services pass along with it. They are unsure how to get both onto the request from their TypeScript backend.

In OpenTelemetry these travel as the `traceparent` and `baggage` headers. The Anthropic TypeScript SDK sends them through the globally registered propagator, which is the component that writes such headers. To get both, the team combines `W3CTraceContextPropagator` and `W3CBaggagePropagator` in a `CompositePropagator` and registers the result:

```typescript
import { propagation } from "@opentelemetry/api";
import {
  CompositePropagator,
  W3CBaggagePropagator,
  W3CTraceContextPropagator,
} from "@opentelemetry/core";

propagation.setGlobalPropagator(
  new CompositePropagator({
    propagators: [new W3CTraceContextPropagator(), new W3CBaggagePropagator()],
  }),
);
```

All three classes are imported from `@opentelemetry/core`, while `propagation` comes from `@opentelemetry/api`. The step is needed because `TracerProvider` from `@opentelemetry/sdk-trace` registers no propagator of its own.